**Q: We spun up a fresh workspace for a project and enabled the federation rule for just that workspace. The JWT matches, but the exchange fails. What did we skip?**

Check the service account's membership. An Anthropic service account is automatically a member of your organization's default workspace only. To act in any other workspace, it has to be added as a member there.

In Workload Identity Federation, a rule enabled for one workspace scopes the token to that workspace, and the exchange fails if the rule's service account isn't a member of it. Add the service account (`svac_...`) to the new workspace and retry. The membership requirement also covers service account keys scoped to the organization, so switching to such a key would not get around it.